**Which Agent SDK option turns on agent teams? I can't find it.**

You can't find it because agent teams are not directly configured through Claude Agent SDK options. They are a Claude Code CLI feature. An agent team coordinates multiple Claude Code instances using shared task lists and direct messaging between agents. One session acts as the team lead and coordinates work across independent teammates.

If your actual goal is narrower, such as handing an isolated research or review task to a fresh context, the SDK does offer that through subagents. Those are set up with the `agents` parameter plus `allowedTools: ["Agent"]`.